# Code review: a shell download of an eligibility list on Claude Platform on AWS

A developer at a platform that Anthropic has approved for eligibility list downloads submitted this script. It calls the Download Eligibility List endpoint, which returns the file of one version.

```bash
curl https://aws-external-anthropic.$AWS_REGION.api.aws/v1/user_profiles/eligibility_lists/$ELIGIBILITY_LIST_ID/content \
    -H 'anthropic-version: 2026-10-21' \
    --aws-sigv4 "aws:amz:$AWS_REGION:aws-external-anthropic" \
    --user "$AWS_ACCESS_KEY_ID:$AWS_SECRET_ACCESS_KEY" \
    -H "x-amz-security-token: $AWS_SESSION_TOKEN" \
    -H "anthropic-workspace-id: $ANTHROPIC_AWS_WORKSPACE_ID" \
    -o list_file
```

**Blocking: the beta header is missing.** This endpoint is in beta, and requests must carry `platform-efs-attestation-2026-11-05` in `anthropic-beta`.

**Blocking: the copy is never checked.** The version has a `file.size_bytes` field and a `file.sha256` field. The script should measure the saved copy's length and SHA-256 hash, compare them with those two values, and download again when either one differs.

**Approved as written:** the regional host, the SigV4 signing string, the credentials and the session token. `anthropic-version` and `anthropic-workspace-id` are both optional string headers that the endpoint accepts, so they can stay.

The revision below assumes that `EXPECTED_SIZE` and `EXPECTED_SHA256` already hold the version's two values:

```bash
curl https://aws-external-anthropic.$AWS_REGION.api.aws/v1/user_profiles/eligibility_lists/$ELIGIBILITY_LIST_ID/content \
    -H 'anthropic-version: 2026-10-21' \
    -H 'anthropic-beta: platform-efs-attestation-2026-11-05' \
    --aws-sigv4 "aws:amz:$AWS_REGION:aws-external-anthropic" \
    --user "$AWS_ACCESS_KEY_ID:$AWS_SECRET_ACCESS_KEY" \
    -H "x-amz-security-token: $AWS_SESSION_TOKEN" \
    -H "anthropic-workspace-id: $ANTHROPIC_AWS_WORKSPACE_ID" \
    -o list_file

size=$(wc -c < list_file)
hash=$(sha256sum list_file | cut -d' ' -f1)
if [ "$size" -ne "$EXPECTED_SIZE" ] || [ "$hash" != "$EXPECTED_SHA256" ]; then
    echo "mismatch: download again"
fi
```

The two tests are joined with `||` because a single mismatch is enough to reject the copy.